**`bucket_name`: length, characters and uniqueness**

`bucket_name` gives the name of your Amazon S3 bucket inside `provider_config` when you register External Storage for Enterprise Frontier Safeguards (EFS, in beta) through the Admin API. Its length runs from 3 to 63 characters. Only lowercase letters, digits and hyphens are allowed, which rules out uppercase letters and dots. The first and last characters must each be a letter or a digit, so a hyphen can appear only in the middle. The name must also be globally unique.